Two engineers at a logistics firm disagree about reining in a routing agent built on the Claude API. One wants to kill any run that drags on. The other wants to tell the model how much room it has left and let it wrap up.

They are describing the two kinds of limit on an agent's longest task. A stop is enforced from outside the model, either by your code or by the API. Examples are `max_tokens`, which the API enforces, and a turn cap or timeout, which your code enforces. A signal is a count that the model can see and pace itself to, such as a task budget, a last-call message or a clock shown to the model.

The firm need not choose a side. A stop alone ends the task with no answer, and a signal alone won't help if a call stalls, so the two work best together.